Inspecting the message queue once an interrupted turn's `SDKResultMessage` has arrived gives an unreliable picture in the TypeScript Agent SDK, because the next queued turn begins right away and alters the queue. A better record exists on Claude Code v2.1.205 or later: a snapshot captured when the interrupt is processed, which on a clean interrupt comes ahead of that result message. It is the receipt that `interrupt()` resolves with, typed `SDKControlInterruptResponse`.